A user who is developing FDA submission documentation for an investigational product, or who asks Claude "Help me design a clinical study", is making the kind of request that one skill in Anthropic's Life Sciences Marketplace for Claude Code is written for. Requests such as "Research similar trials for [intervention]", "Create a clinical trial protocol" or "Generate protocol for [device/drug]" are meant to call it up as well. The skill that names these situations in its description is the clinical-trial-protocol-skill, which produces protocols for medical devices or drugs.